**Q: Just checking my understanding: with Zoom user logins, once the refresh token itself expires there's nothing left but to send the person through authorization again?**

Correct. In the timeline that the partner-built Zoom plugin's oauth skill (in Anthropic's knowledge-work-plugins repository) gives for User OAuth and Device Flow, an expired refresh token means the user must re-authorize by restarting the OAuth flow. That commonly happens after about 90 days, a figure the skill treats as changeable.

Before that point the cycle runs without the user. They authorize once and the app receives an access token and a refresh token. Each time the 1-hour access token expires, a refresh request returns a new access token together with a new refresh token.